**Design note: what governs group access to a Claude project**

On Enterprise plans, a Claude project can be shared with a group as an alternative to adding members one by one. The feature is currently in beta. Some events change who can open such a project, and others leave access untouched.

*Membership drives access.* Someone who joins the group later gains access automatically. Someone who leaves loses it, unless they have access to the project another way. Deleting the group removes its access to every project that was shared with it.

*The organization sets the boundary.* One group may span child organizations, while a shared project remains scoped to its own organization. Belonging to the group is therefore not sufficient, because a person must also be a member of the organization to which the project belongs.

*Group visibility is about discovery only.* It determines who can find the group in the picker used for sharing. After the project has been shared, group members who meet the organization condition can open it even when the group isn't visible to their organization.

*The permission level sets what members can do.* A share carries either "Can view" or "Can edit." The first allows seeing contents, knowledge, and instructions and chatting in the project, without editing. The second allows modifying instructions and knowledge, updating member settings, and actively contributing.

*Archiving changes none of this.* An archived project keeps all members, permission levels, and project knowledge, and unarchiving brings them back exactly. Access is revoked by removal in the project's sharing settings, which can happen before or after archiving.